**Three company sizes compared: AI agent survey results**

The 2026 State of AI Agents Report on claude.com divides its respondents into Startups & SMBs (small and mid-sized businesses), Mid-Market companies and Enterprises. Several measures move with company size.

| Measure | Startups & SMBs | Mid-Market | Enterprises |
|---|---|---|---|
| Very optimistic about AI agents in 2026* | 78% | 38% | 64% |
| Somewhat optimistic* | 22% | 53% | 36% |
| Challenge: security or compliance concerns | 36% | 40% | 44% |
| Challenge: cost of implementation | 48% | 43% | 40% |
| Challenge: employee resistance or training needs | 51% | 38% | 36% |
| Employees spend more time on strategic or creative work | 57% | 65% | 70% |
| Employees spend more time learning new skills | 63% | 71% | 74% |

*Among decision makers at director level or above using only off-the-shelf AI agents.

The challenge rows count problems that respondents had encountered or anticipated when deploying agents. Security and compliance worries grew with size, whereas cost worries shrank. Employee resistance and training weighed most on the smallest companies, which the report describes as significantly more likely to struggle with the human side of adoption.

On how time has been spent since agents were deployed, enterprises led both rows. Optimism did not follow size in a straight line, since the mid-market had the smallest very optimistic share, below both startups and enterprises.

Enterprises also led on forward plans. Across all organizations, 81% intended to move beyond simple task automation toward more complex AI projects in 2026; among enterprises the share was 87%.